**What is a "Claude for Work account"? I keep seeing the phrase, and I only know that my company gave me a login.**

A Claude for Work account is the account tied to your organization's Claude for Work plan. Claude for Work covers two plans, Team and Enterprise, so a login that your company issued under either one is a Claude for Work account, also called a Work account.

The label tells you who is in charge of the account. The organization's designated Primary Owner manages it along with all of its associated data, and the organization decides which Claude services and features it can reach. Its use is governed by the agreement between Anthropic and the organization.